**I filtered Claude Academy enrollments with `updated_at[gt]` and got a record stamped a bit earlier than my cutoff. Did I set the window up wrong?**

Probably not. On the Admin API's `GET /v1/organizations/academy/enrollments`, the two "read from" filters, `updated_at[gte]` and `updated_at[gt]`, can also return enrollments that last changed slightly before the time you give. The "read to" end of a window uses `updated_at[lte]` or `updated_at[lt]`.

All four filters have two requirements: the request sets `order_by=updated_at`, and the time includes a time zone, as `2026-10-08T18:04:10Z` does. This request reads a one-day window:

```http
GET /v1/organizations/academy/enrollments?order_by=updated_at&updated_at[gt]=2026-10-08T18:04:10Z&updated_at[lte]=2026-10-09T18:04:10Z
```